**Q: I juggle four Claude Code tabs. Which setting do I enable so my terminal shows which ones are busy and which are stuck waiting for me?**

Claude Code has no setting for it, because nothing needs turning on. The feature depends on your terminal implementing the OSC 7501 Program Status Protocol. A terminal that does can show, for each interactive Claude Code session, whether it is working, waiting on you, or done, which suits long tasks and several parallel sessions. Your terminal's documentation tells you whether it implements the protocol and where the status appears. On the Claude Code side, status reporting requires v2.1.295 or later. Check your version in the shell:

```bash
claude --version
```